Reconnecting with consolidation is the procedure a Claude Managed Agents client follows because the SSE (server-sent events) stream has no replay. That stream is the primary way to receive agent output in real time. On every connect and every reconnect, the steps run in this order:

1. Open `GET /v1/sessions/{id}/events/stream`.
2. Fetch `GET /v1/sessions/{id}/events`.
3. Dedupe by event ID.
4. Proceed.